Every incident write-up on a pricing team looks different, and the tech lead is tired of reminding people which headings to use and chasing down who owns the failing code.

Carvana's retail science team handles this with Claude Tag in Slack, according to Anthropic's case study on the online car retailer. The flow runs on a standing prompt and a fixed format for root-cause write-ups. Alerts arrive already investigated: Claude Tag works out who owns the broken code, tags them, and lays out its analysis in the exact shape the team asked for. It picked that format up once, from a single prompt, and has kept to it since. Engineers now ask Claude Tag to open the pull request straight from the analysis, so fixing a bug becomes one more message in the same Slack thread.